`sessions.create`, reached as `client.beta.sessions.create()` in the TypeScript SDK, opens a session in Claude Managed Agents (beta). The `agent` field points to an agent that must already exist, here by ID and version, and `environment_id` selects a previously created environment. `title` names the session, `resources` attaches things such as a GitHub repository, and this example sets `async_tools` to `{ type: "enabled" }`.

```typescript
const session = await client.beta.sessions.create({
  agent: { type: "agent", id: agent.id, version: agent.version },
  environment_id: environment.id,
  async_tools: { type: "enabled" },
  title: "Code review session",
  resources: [
    {
      type: "github_repository",
      url: "https://github.com/owner/repo",
      mount_path: "/workspace/repo",
      authorization_token: process.env.GITHUB_TOKEN,
      checkout: { type: "branch", name: "main" },
    },
  ],
});
```